**Our agent's cache hit rate matters a lot. Can users toggle a "be extra thorough" mode partway through a chat without losing the cached prefix?**

Yes. Leave the top-level `system` prompt alone and put the mode change inside `messages`. Anthropic's Python orchestration mode example for the Claude API (a session-level switch that makes parallel subagent fan-out the default) passes the same `SYSTEM_PROMPT` on every request for the whole session. Turning the mode on or off appends a mid-conversation system message, which is an entry with the `system` role:

```python
due.append({"role": "system", "content": MODE_ENTER})  # full mode text
due.append({"role": "system", "content": MODE_EXIT})   # exit notice
```

Nothing earlier in the prompt is edited, so the prompt cache stays intact. Mid-conversation system messages work only on the models and platforms that support them. The example runs on `claude-opus-5-6`.